"Which group of requests did we send last?" asks a support operations lead whose colleague is on leave. The team has been submitting ticket-tagging work to Claude in bulk, and she has no record of the IDs. The Claude API's beta Message Batches API can show her. Each bulk submission is a Message Batch, a group of Message creation requests, and this call lists them:

```
GET /v1/messages/batches
```

The endpoint lists all Message Batches within a Workspace, and its path takes no batch ID. The order helps with her question, since the most recently created batches are returned first. The newest submission is at the top of the list, and older ones follow.